**The `description` field of a Claude tool**

`description` is the text field in a Claude tool specification that explains the tool, and it is crucial for helping Claude understand that tool. A tool specification is the definition of a function that Claude can call, made up of `name`, `description` and `input_schema`. A good `description` explains what the tool does, when to use it, and what it returns. The recommended length to aim for is 3-4 sentences.